A matter folder in the matter-workspace layout of Anthropic's privacy-legal plugin (claude-for-legal repository) is named by the matter's slug and contains three files plus an optional subfolder:

```
matters/<slug>/matter.md
matters/<slug>/history.md
matters/<slug>/notes.md
matters/<slug>/outputs/
```

`matter.md` records the client, counterparty, matter type, key facts and overrides. `history.md` is a dated log of events, decisions, drafts and reviews. `notes.md` holds free-form working notes, and `outputs/`, when present, holds skill outputs for that matter.